**Q: Our researchers use the Claude Science plugin in chat all day, yet the science line in our per-user token report looks tiny. Shouldn't it all land there?**

Not necessarily. The product value `science` in the legacy `GET /v1/organizations/analytics/user_usage_report` endpoint is Claude Science, but use of the Claude Science plugin in chat and Cowork can be reported under `chat`, `cowork` or `chat_cowork_unified` instead. That last value is Chat and Cowork unified, which is Cowork's features inside claude.ai chat. When you group with `group_by[]=product`, some of your researchers' plugin usage may sit in those three rows, so the `science` row alone can undercount it. The report is open to organizations on a Claude Enterprise plan, with an API key that has the `read:analytics` scope.